**What to check when Claude's reply misses the mark**

When a reply from Claude isn't useful, four questions cover the recommended ways to improve it. Was the request put simply and clearly? Did the prompt carry as much context as it could? If the task was complex, was it divided into substeps? Has the user responded to Claude with feedback? These questions correspond to the four prompt-crafting principles in the Claude Help Center: a simple and clear ask, full context, substeps and feedback.